**Does `memories.create` overwrite an existing path?**

*I treat paths in a Claude Managed Agents memory store like keys in a dictionary: write to the same one and the value gets replaced. Correct?*

It doesn't replace anything. In a memory store (public beta), `memories.create` is addressed by path and creates a new memory, a text file of up to 100KB, at that `path`. The Python call takes the store ID first:

```python
mem = client.beta.memory_stores.memories.create(
    store.id,
    path="/preferences/formatting.md",
    content="Always use tabs, not spaces.",
)
```

When the path is already occupied, the API returns `409` with `memory_path_conflict_error`. That error includes `conflicting_memory_id`, the `mem_...` ID you can pass to `memories.update` to change the existing memory. Never put credentials, API keys or tokens in `content`, because memories are returned verbatim into later sessions that mount the store.